"Has the Claude API been updated since this integration was written?" A developer might ask this while moving an application from an earlier Claude version to Claude Opus 5.6. The API overview gives detailed specifications and the Models overview gives performance comparisons, but API updates have a reference of their own. To review them during a migration, the developer reads the Claude Platform release notes.